Twelve indie developers submit automation scripts to a board-game publisher's playtesting agent, and the publisher can't vouch for any of that code. Its engineer wants a compromise in one submission to stay away from the other eleven. The agent runs on Claude Managed Agents (beta) with self-hosted sandboxes, through Claude Models on Google Cloud (Anthropic managed), where the team writes its own worker, the program that claims work and serves sessions.

On this platform, the unit to separate is the Google Cloud project. The worker authenticates with cloud credentials, and its IAM role applies to every workspace in the project. A workspace per developer would therefore leave all twelve within one worker's reach. The fix is a separate Google Cloud project for each untrusted workload, so the engineer creates one project per developer. Tool calls should also run where they can't touch the worker's cloud credentials or the metadata server.